**`claude-haiku-5-5`, `claude-fable-5-2` and `claude-mythos-5-2` in the PHP SDK**

The model `claude-haiku-5-5` was added to the Anthropic PHP SDK in version 0.56.0, released on 2026-10-07, alongside typed tool calls for the computer and browser toolsets. Two more models, `claude-fable-5-2` and `claude-mythos-5-2`, followed together in version 1.7.0, which was released on 2026-11-09.